**Planning memo: what changes for prompt caching if we switch platforms**

Our research assistant has two parts. One sends requests through the Messages API, and the other runs on Managed Agents. Both benefit from prompt caching, which reuses a repeated prompt prefix to cut cost and latency. We run on the Claude API today, and this memo checks each candidate platform.

**Starting point.** Release status follows the API. Prompt caching is Available on the Messages API and in Beta on Managed Agents, and each covers all models, so model choice does not decide the question.

**Platforms that list caching for both parts.** Three platforms offer it through the Messages API (Available) and through Managed Agents (Beta):

- Claude API
- Claude Platform on AWS
- Claude Models on Google Cloud (Anthropic managed)

**Platforms that list caching for the Messages API only.** Four platforms have a single entry, the Messages API, Available for all models:

- Amazon Bedrock
- Amazon Bedrock (bedrock-runtime)
- Claude Models on Google Cloud (Google managed)
- Microsoft Foundry

The names are easy to confuse. Claude Platform on AWS and Amazon Bedrock fall in different groups, and so do the Anthropic-managed and Google-managed offerings on Google Cloud.

**Work needed for the agent part.** On a platform in the first group there is nothing to switch on, because Managed Agents always caches. Its entries have a 5-minute lifetime by default, and we can follow cache reads and writes in each session's usage.

**Recommendation.** Shortlist Claude Platform on AWS and the Anthropic-managed Google Cloud offering, since both list caching for our two APIs. The plan should record that the Managed Agents side is Beta.